Reviewing a simple circuit board takes an electronics firm's design-check agent about 20 turns on the Claude API, while a dense board takes about 40. The hardware lead expected dense boards to cost twice as much, yet they cost far more than that.

Resending explains the gap. On every turn of an agentic task, the request carries the system prompt, the tool definitions and each prior turn again. In the 40-turn review, the first turn is sent 40 times, the second 39 times, and so on down the line. Task cost therefore grows with roughly the square of the turn count, which puts a review of double the length near four times the price.

Prompt caching is the feature that fits. The agent still sends the growing conversation, but whatever is already cached is billed at the model's cache-read rate, a small fraction of base input that differs by model.